A game studio's release bot keeps getting throttled when it publishes plugins, so the developer creates three more keys and rotates among them. The throttling doesn't ease.

Extra keys add no capacity, because the Plugins API for Claude Enterprise organizations counts its rate limits across all of an organization's keys. Every script shares the same 300 reads and 60 writes per minute, so the bot has to slow down or coordinate with other jobs. These limits are separate from the organization's other Admin API limits, which means other Admin API traffic doesn't use them up.

Reads that pass `organization_id` follow a specific accounting rule. Such a read counts against the limit of the organization the key was created in. If the key has no organization of its own, the read counts against the parent organization's limit. A job that varies `organization_id` with one key therefore still draws on a single read allowance.